Rogo, the finance AI platform, was drawn to Claude by two things, according to Head of Product Strib Walker, and the first was long-context reasoning over finance documents. He listed data rooms, multi-year filing sets, transcript archives, and internal research libraries as examples. Walker said that reasoning effectively over a fully utilized context window is exactly what diligence and deep research demand. The Claude models he named as integrated on the platform were Claude Opus 4.7 and Claude Sonnet 4.6.